MCP elicitation gives a user the chance to sign off on a step while a Model Context Protocol (MCP) server's call is paused. Anthropic's Claude changelog offers two examples of such steps: a payment and deleting data. The server stops partway through the call, shows the user a form or sends a link, and later resumes from the same point. This works with servers that support elicitation.